Weekly scans would suit a robotics simulator project better than monthly ones, but Claude Fable 5.2 reading the entire codebase alone is too expensive to run that often. The maintainer wonders what handing the reading to helpers would lose.

In Claude Managed Agents, multiagent orchestration lets Claude Fable 5.2 act as orchestrator while Claude Sonnet 5.5 subagents each take one part. Anthropic's defect-search benchmark, run before Claude Fable 5.2's release with the orchestrator at `high` effort, measured this as a real trade. The pairing scored mean F1 0.833 for $165 USD per run. Against Claude Fable 5.2 alone at `low`, it was 3.2 points lower for 54% less. Against `medium`, it was 4.3 lower for 56% less, and against `high`, 7.5 lower for 71% less.

The maintainer could delegate the weekly scans and keep solo runs for milestones.